A ski resort's snow-report site has a single GitHub Actions job that sends overnight conditions to the Claude API after each push to `main`. Hoping never to revisit the setup, its developer drafts an access pattern covering every run in the repository.

With Workload Identity Federation (WIF), a federation rule decides which runs may trade GitHub's identity token for an Anthropic access token. It should trust only the intended runs and be as specific as the workload allows. One branch and one event call for the full subject:

```json
"subject_prefix": "repo:your-org/your-repo:ref:refs/heads/main"
```

The looser `repo:your-org/your-repo:*` is reserved for a rule that must match multiple event types from the same repository, since the end of the token's `sub` claim varies among `ref:...`, `environment:...` and `pull_request` events. A rule loosened that way also needs a `claims.ref` constraint. The snow report has one event type, so the narrow prefix stays.